Pricing in Anthropic's elapsed-time experiments applies Claude Opus 5.5 public list prices to model tokens alone, with no charges for the harness's tools. Prompt caching is billed as though a cache breakpoint closed every request and the 5-minute cache lifetime applied. A request thus reads the preceding request's prompt from the cache and writes the remainder. Two cases write the entire prompt: an attempt's first request, and one starting more than 5 minutes after the previous one.